**Q: Claude Console IP allowlist: single IPv4 addresses only, right? That won't scale for us.**

That assumption is mistaken. The allowlist in the Claude Console, which Anthropic released in beta on November 5, 2026, takes three kinds of entries: IPv4 addresses, IPv6 addresses and CIDR ranges. A CIDR range is a notation that describes a whole block of addresses in one entry, so a team does not have to list every machine in a network individually. The cap is 1,000 per organization. Requests to covered services made with the organization's API keys from addresses outside those entries are refused.